**data-consolidate: a connector and an export for the same entity**

When a connector and an export cover the same entity, the data-consolidate skill in Claude for Manufacturing checks key overlap before joining them. Zero or low overlap means they are not two views of one system. The skill then asks which is authoritative, or reads the profile's *Source of truth* line, joins only that one, and sets the other aside by name. It never merges them, and never reports every record of one as unmatched against the other.